**How the metrics-review skill lays out a product dashboard**

Anthropic's product-management plugin, published in the GitHub repository anthropics/knowledge-work-plugins, includes a skill named metrics-review. The skill organizes metrics in a hierarchy: one North Star metric at the top, L1 health indicators (acquisition, activation, engagement, retention, revenue, satisfaction) beneath it, and L2 diagnostic metrics for drill-down. Its recommended dashboard has five tiers that follow this order.

The top row holds the North Star metric with its trend line and target. The second row is the L1 scorecard, which gives four things for each key metric: current value, change, target and status. Key funnels or conversion metrics fill the third row, drawn as a visual funnel so that the drop-off at each stage can be seen. The fourth row covers recent experiments and launches, meaning active A/B tests and recent feature launches with their early metrics. The bottom, or drill-down, tier is for investigation and contains L2 metrics, segment breakdowns and detailed time series.

Segment breakdowns matter because, as the skill notes, an aggregate metric often masks important differences. An overall number that looks flat might conceal one segment that is growing and another that is shrinking.

The skill also sets limits on what goes into this layout. A dashboard that needs scrolling carries too many metrics, and its advice is direct: "If it does not fit on one screen, cut metrics." A raw current value shown without a previous period or target counts as an anti-pattern, and so do metrics that nobody has updated or reviewed in months.